**A worker still holding last month's token**

One of your workers cached a customer's access token, that connection later ended, and the customer has since linked again. The status reads `connected`, yet the worker's Claude API requests fail, because linked billing (Claude Platform OAuth, beta) honors a token only for its issuing connection. Load the new connection's token. If neither a stale token nor a seconds-old connection explains a refusal, give Anthropic support or your account team a refused request's ID. The stale token shows up as 401 `authentication_error` or 403 `user_profile_billing_not_authorized`.